The Claude Console is where a Claude Team plan's monthly API credits can be viewed. All credits appear under Settings > Billing in the linked Console organization, each with its amount and expiry date. That API usage is never charged to the Claude plan. The location matters because it is the Console's billing page, in the Console organization that is linked to the team.